The Google Drive integration is an optional way to give Claude context when setting up a contract review Project. Once it is enabled, Claude can pull playbooks, templates and term lists directly from shared drives. Teams that keep documents elsewhere can connect Microsoft 365, Notion and Box accounts, or use other connectors to reach their documentation.